Claude can build sales decks and documents from CRM data once a user has given it access to their sales tools and work. Examples include a territory review, an account plan, and a customer one-pager. Access to the CRM comes through a connector, which lets Claude search the tool and take actions in it, so the user doesn't have to copy details from one app to another.